A strong cookbook proposal, according to the Claude Cookbooks issue guidelines in anthropics/claude-cookbooks, has five numbered parts. The problem statement says what problem the notebook solves for users. Claude capabilities identifies the API/SDK features it demonstrates. Learning objectives state what users will learn. The outline gives the high-level structure of the proposed notebook, and differentiation explains how it differs from existing cookbooks.